**Refusing a server request without risking your input**

Turning down a sampling request or a form elicitation from an MCP server takes two keystrokes in the terminal Inspector. The second one is `r` when you are rejecting sampling, and `d` (decline) or `c` (cancel) when the dialog is an elicitation. Should you change your mind after the first keystroke, pressing some other key restores the form and nothing you entered is lost. The first keystroke is `Esc`, which in these two dialogs of the MCP Inspector TUI brings up a one-line prompt for that choice.